Every Friday, Priya, a librarian at an agricultural college, collects a dozen articles on soil and crop research and shares them with students through a Telegram channel. Pasted as bare addresses, the list tells readers nothing about what each item says or when it appeared.

For this she can turn to `telegram-editorial-link-digest`, one of the skills in the Claude marketplace plugin Telegram Posts Skills - Automations.app. The skill creates a Telegram channel digest, weekly roundup, resource bundle or news post. Priya's Friday list is a weekly roundup, and a set of readings for one course would be a resource bundle. Whichever form is chosen, the post is meant to carry accurate summaries, dates, clear sources and verified links. Students would then see what each article covers, its date, where it comes from, and a link that has been checked.